An empty folder is all Hana has so far for a wedding-planning app, where she wants Claude to draft toast outlines. She works in TypeScript and needs to know what to install before writing any code.

The Anthropic TypeScript SDK is published as the npm package `@anthropic-ai/sdk`, and it gives her a client for the Claude API. Three npm commands prepare the project, run inside a new directory:

```bash
mkdir claude-quickstart && cd claude-quickstart
npm init -y
npm pkg set type=module
npm install @anthropic-ai/sdk
```

The first initializes the project, the second sets its `type` to `module`, and the third adds the SDK. Hana then puts her request to `claude-opus-5-6` in a file; the Claude API quickstart calls it `quickstart.ts`. She launches it the same way the quickstart does:

```bash
npx tsx quickstart.ts
```